**Q: `/corporate-legal:closing-checklist` with no argument. It just gives me the status report, right?**

Right. The closing-checklist skill, part of the corporate-legal plugin in Anthropic's claude-for-legal repository, takes one optional argument: an item ID plus a status update. Without it, the skill runs Mode 4, which reports the blocking items, the critical path and the days to close. Supply an update and it runs Mode 3 instead, which updates that item on the deal's checklist. An update looks like this:

```
/corporate-legal:closing-checklist
CP-002: Acme responded, consent form attached, needs countersignature
```

Here `CP-002` is the ID of a condition precedent on the checklist, and the rest of the line is the status update.